When a Slack channel needs Claude to reach data held in a Google service, such as documents in Google Drive, the goal is a single credential that belongs to the agent and can access that data. A member's personal claude.ai connector isn't offered when adding a Claude Tag connector, because these connectors authenticate Claude itself. An admin has two options for supplying the agent's credential: sign in using an account created for Claude, or provide a Google service-account key.